One product may serve a live chat that streams its replies and also run large jobs in batches against the same tool catalog. Both paths can rely on Claude discovering tools on demand. In the chat, the search call and its results show up as events in the stream. In the jobs, Message Batches API requests can carry the same feature, which is the tool search tool.